The tool use module of "Claude with Amazon Bedrock", a course on Claude Academy, starts with an introduction and then covers tool functions, JSON Schema for tools, handling tool use responses, running tool functions, sending tool results and multi-turn conversations with tools. Its later lessons are on adding multiple tools, batch tool use, structured data with tools, flexible tool extraction and the text editor tool. A quiz on tool use follows the last lesson.